Before colleagues add anything to Claude, Emeka, an IT administrator at a consulting practice, records what each add-on contains. A partner has asked for a market research tool, and Emeka wants to know how many components come with it and what they are called.

The tool is IDC Quanta, a plugin in the Claude marketplace. Under "What's included," its listing names a single item, `idc-quanta`. The item's description opens with "IDC market intelligence and technology sourcing, grounded in live IDC data." Among the market intelligence topics it names are market size, growth and forecasts; vendor revenue, share and rankings; and IT and vertical spending.

Emeka's inventory entry therefore has one line, `idc-quanta`, with a note that the plugin requires an IDC subscription. He can check the entry against the listing at claude.com/marketplace/plugins/idc-quanta.